Chats and reviewed queries each have three tools named for them in one Claude marketplace plugin for governed enterprise data. On the reviewed-query side, the names are `get_reviewed_query`, `list_reviewed_queries` and `delete_reviewed_query`. On the chat side, they are `cancel_chat`, `new_chat` and `get_chat_result`. All six appear in the tool list on the listing for WisdomAI.